**What a request about Claude's Slack settings must carry**

A call that reads or changes Claude's settings in a Slack channel identifies itself with an API key, a version, and a beta name. The key goes in `x-api-key`, the version `2026-10-21` goes in `anthropic-version`, and `experimental-claude-tag-2026-10-21` goes in `anthropic-beta`. When the call is a POST that sends JSON, `content-type: application/json` joins them. These are the headers of the Claude Tag API (beta, Claude Enterprise plan), served under `https://api.anthropic.com/v1/organizations/claude_tag`. This read uses the channel's `slch_` ID, saved as `CHANNEL_ID`:

```bash
curl \
  "https://api.anthropic.com/v1/organizations/claude_tag/slack_channels/$CHANNEL_ID?include_inherited=true" \
  -H "x-api-key: $ANTHROPIC_API_KEY" \
  -H "anthropic-version: 2026-10-21" \
  -H "anthropic-beta: experimental-claude-tag-2026-10-21"
```